A medical writer at a small device company is planning how long reviewers will need for the operational chapters of a trial plan. She wants to know how much text to expect on stored samples, on who does what, and on safety.

Her team drafts with the clinical-trial-protocol skill from Anthropic's anthropics/life-sciences repository, and the skill sets target lengths in advance. Its Step 4 subskill, "Clinical Protocol Operations and Statistics" (`references/04-protocol-operations.md`), generates protocol Sections 8-11 and attaches a line budget to each subsection of Section 10. Subsection 10.4, Future Use of Stored Specimens and Data, gets about 30 lines. Subsection 10.5, Key Roles and Study Governance, gets 40 lines, and 10.6, Safety Oversight, gets 50. Section 10 as a whole, Supporting Documentation and Operational Considerations, is budgeted at 400 lines.